**Where Revoke API Key belongs and what it returns**

Revoke API Key, `POST /v1/organizations/api_keys/{api_key_id}/revoke`, is one of the beta organization endpoints in the Claude API reference. Its job is to turn an API key off permanently. On success it returns a `BetaAPIKey` object, which describes an API key; the example 200 response includes fields such as `id`, `name`, `status` and `type`.